`mcp_directory_server_created` appears in the Claude Compliance API activity feed (`GET /v1/compliance/activities`) when the organization has created an MCP directory listing in draft form. `mcp_directory_server_deleted` appears when the organization has deleted its MCP directory listing. Both activity types point to the listing with the string field `mcp_directory_server_id`, which is the tagged ID of the MCP directory listing.